**Q: First time using Claude Managed Agents. I've created a session, and now I'm unsure about the order: do I send my message and then start listening, or the other way around?**

Listen first. The pattern in the Claude Cookbook's MongoDB Atlas fraud-review example opens the event stream, sends the kickoff message inside that block, and then iterates over the stream. The kickoff is a `user.message` event with text content. In the Python SDK:

```python
kickoff = {
    "type": "user.message",
    "content": [{"type": "text", "text": "Review these flagged transactions: txn-review-high"}],
}
with client.beta.sessions.events.stream(session_id=session.id) as stream:
    client.beta.sessions.events.send(session_id=session.id, events=[kickoff])
    for ev in stream:
        print(ev.type)
```

A real loop replaces the `print` with code that answers custom-tool calls and breaks when the run is done.